**Can a plugin gain a new version without its `updated_at` changing? How would I spot that?**

Yes, a waiting version can do this: it is stored first and becomes the served version, the one members receive, only later. In the Claude Enterprise Plugins API, a waiting version moves the plugin's `updated_at` at the moment it becomes served, but storing it does not necessarily move the timestamp.

To catch one early, save each plugin's `latest_version_id`, the ID of its newest version, on every run of your inventory job. On the next run, compare the saved value with the one returned by `GET /v1/organizations/plugins?limit=100`. A different ID means that a version has been stored since the last run, whatever `updated_at` says.